Wordsmith was founded by a lawyer-turned-CTO to provide reliable AI-powered legal technology for in-house legal teams. Anthropic's Founder's Playbook describes two ways the startup uses Claude. Claude is the reasoning engine for Wordsmith's contract review, agreement drafting and document review capabilities. Separately, the engineering team uses Claude Code for building and evolving the platform itself.